Large batches, whether several hundred documents to review, numerous sources to cross-check or a single step to repeat item after item, have a dedicated mechanism in Claude Managed Agents multiagent sessions (beta). With the `multiagent_20261001` type it is active unless `workflows` is `{"type": "disabled"}`. Keeping it on is advised for each team, except where the user declines it or wants the agent's cost kept down, and the session should be given a budget. The coordinator (the delegating agent) needs a `system` prompt line listing which tasks trigger a run. The mechanism is called dynamic workflows.